Someone who wants to reach an Oracle Database, run queries on it and work with the data stored there can find a plugin for that purpose in the Claude marketplace. The plugin is named OracleDB, and the marketplace marks it as Anthropic verified. Connecting, querying and interacting with Oracle Databases and their data are the three capabilities that the OracleDB entry names.